Omar runs IT for a community theatre and has a TypeScript server that lets an AI assistant look up rehearsal times as plain text. He has also built a calendar page, but nothing connects the two, so the cast still reads lists of dates.

MCP Apps join a Model Context Protocol tool to an interactive UI. The server of an MCP App has two jobs. First, it registers a tool that includes the `_meta.ui.resourceUri` field. Second, it registers a resource handler that serves the bundled HTML. The same URI appears in both:

```typescript
const resourceUri = "ui://rehearsals/mcp-app.html";

// in the tool's definition
_meta: { ui: { resourceUri } }
```

Omar uses `registerAppTool` for the tool and `registerAppResource` for the HTML, both imported from `@modelcontextprotocol/ext-apps/server`. When the host calls the tool, the UI is fetched and rendered, and the tool result is passed to it on arrival.